The External Researcher Access Program, Anthropic's free API credit program for high-priority AI safety and alignment research, notifies approved applicants promptly after its monthly evaluation. That evaluation takes place on the first Monday of each month. An applicant who has not heard back has not been approved, since Anthropic does not provide individual responses to unapproved submissions.